**Getting charged for Claude on a different day of the month**

Suppose a subscriber would rather pay for Claude Pro, Max, or Ultra on the 1st of the month than on the current day. For a plan bought on the web, the way to get there is indirect. The subscriber first unsubscribes from the existing plan and then signs up again on the 1st, which starts a new monthly billing cycle from that day. These two steps are needed because Claude has no direct method for changing the subscription billing date.